# Design note: defensive choices in a Python usage and cost reporter

This note describes a reporting job built on Anthropic's Admin API for Claude API usage and cost, following the Claude Cookbook's Usage & Cost Admin API guide. Both endpoints sit under `https://api.anthropic.com/v1/organizations`, need an Admin API key, and return time buckets (fixed intervals of aggregated data).

**Cost requests are aligned and capped.** The job sends a GET to `cost_report` with four parameters. `start_time` and `end_time` are snapped to the start of the day in UTC.

```python
params = {
    "starting_at": start_time.strftime("%Y-%m-%dT%H:%M:%SZ"),
    "ending_at": end_time.strftime("%Y-%m-%dT%H:%M:%SZ"),
    "bucket_width": "1d",
    "limit": min(days_back, 31),
}
```

**Amounts are parsed, not trusted.** A cost result's `amount` may be a string. The job passes strings through `float(amount)` before adding them and falls back to 0 on `ValueError` or `TypeError`.

**Usage pagination has two natural exits.** The Messages Usage API (`usage_report/messages`) returns `has_more` and `next_page`. As long as `has_more` is true, the job repeats the request unchanged except for `page`, which takes the `next_page` value. It stops once `has_more` is false, and also if `next_page` comes back empty.

**A page cap is the third exit.** Setting `max_pages = 10` guards against an infinite loop. Totals are kept outside the loop so that they aggregate across every page fetched.

**The cache ratio cannot divide by zero.** Cache efficiency is the share of input tokens read from the cache: cache reads over the sum of uncached input, cache creation and cache reads, multiplied by 100. When that sum is 0, the job reports 0 rather than dividing.